Developers whose Claude Code is authenticated against a Claude Console org must re-authenticate to use their company's Claude Enterprise organization. Two choices matter: the login method should be "Claude account with subscription", and the organization should be the Enterprise one, since the Console org and a personal account are both wrong picks. These choices come up after clearing old Console credentials, running `claude` in a terminal and entering `/login`. After authorizing, the last step is verification, and the command for it is `/status`, which should show the Enterprise organization.